# Pull request comments: moving self-hosted Claude Managed Agents from Compose to Helm

The change under review moves a self-hosted Claude Managed Agents server from the Docker Compose stack to the server Helm chart on Kubernetes. It also keeps a Compose copy for local testing. Its description says that network exposure stays the same.

**Comment 1, on metrics.** The description reasons from this setting, which on its own, with no address, makes the Prometheus endpoint listen on `localhost:9464`:

```
OTEL_METRICS_EXPORTER=prometheus
```

That address is reachable only from the same machine. The new setup turns the endpoint on through the Helm chart, and then it listens on port 9464 of every server pod. The endpoint asks for no credential, so anything with a route to a pod's address can reach it. Please add a NetworkPolicy that blocks unwanted traffic, or leave the endpoint off, which is its default.

**Comment 2, on the egress gateway.** The gateway is an optional proxy between the sandboxes and the internet. The server's listener for it is off by default. Once on, it uses port 8410 on every interface and asks for the gateway's key. It speaks plain HTTP, and its answers carry stored credential values. No objection here, since the Helm chart, like the Compose stack, lets only the gateway reach it. If anyone later runs the server some other way, that restriction becomes their job.

**Comment 3, on the test copy.** The Compose stack publishes port 8400 on the Docker host's `127.0.0.1`, and `CMA_PUBLISH_ADDRESS` in `.env` publishes it elsewhere. Leaving that variable unset is right for local testing. Please confirm that the host runs Docker Engine 28.3.3 or later, because some earlier releases let machines on the local network reach a loopback-published port.